**The steps inside thinking**

Thinking is the stage in which a supported Claude model, such as Claude Opus 5.6, prepares its answer before writing it. The stage consists of four kinds of work: Claude restates the problem, tests approaches, checks results, and drops the paths that don't hold up. The answer is then written from whatever survived. None of this supplies new facts. Claude's material remains the prompt you sent, any tool results, and its training.